It is the middle of a quarter, and Priya's investment committee has to decide on a follow-on check by Friday. Her worry is stale data: the last quarterly figures are weeks old, and she does not want the committee reasoning from them.

How fresh are the numbers if she asks through the AngelList plugin for Claude? According to AngelList's listing in the Claude marketplace, the financials behind AngelList MCP, on which the plugin is built, refresh daily instead of once a quarter. The listing ties this to the decision Priya faces, saying that "Investment decisions get made on current numbers."

The daily refresh is AngelList's own claim. On that schedule, Priya can prompt for the fund's financials during the week of the decision and need not wait for the next quarterly cycle.